**Identity fields in Claude Code's standard attributes**

The standard attributes on each Claude Code OpenTelemetry event include `user.id` and `session.id`, the latter identifying a single session. Four further attributes describe the authenticated user: `user.email`, `user.account_uuid`, `user.account_id`, and `organization.id`. These four are present when the user is signed in with a Claude account. In a cloud session, they appear when the session's own credentials carry them.